**Q: With both `{"type": "self"}` subagents and workflows enabled on a Claude Managed Agents researcher, can the system prompt just say "delegate when useful"?**

That line leaves out workflows. The coordinator has two mechanisms in this beta feature, so its `system` prompt should cover each: copies of itself for independent sub-questions, and a workflow run for reading at larger scale.

```python
system="You are a research assistant. When a request splits into independent sub-questions, delegate each to a copy of yourself, one self-contained task per copy, then verify and combine their reports. When a request needs dozens of sources read, start a workflow run that reads them in parallel and combines the findings."
```

One exception applies. An agent that answers one question at a time and delegates only that question's reading to itself sets `workflows: {"type": "disabled"}` and drops the workflow sentence, unless a question spans hundreds of documents.